**Q: I've been customizing the ELA path of `k12-lesson-plan-creation`, and I figured the sorting criteria live inside `shared.exit_ticket` next to the prompt. Do they?**

They live outside it. In the skill's ELA mapping for `lesson.json` (anthropics/k12-teacher-skills), `shared.exit_ticket` holds the prompt for the lesson's closing item and an optional note to the teacher about collecting it:

```
{student: <prompt>, teacher?: <collection note>}
```

The criteria for sorting responses into Got it, Almost there and Needs re-teaching go in a separate `cards` block. The skill tells Claude to place that block in the lesson plan after pulling in the exit ticket, and it points to `example_lesson.json` for an example.